**Q: We run fast mode with server-side fallback on the Claude API. I've been budgeting one request per attempt against rate limits. Is that always right?**

Not in one case. With server-side fallback, where the API retries on another model for you, an attempt can be refused at fast speed and then run at standard speed. That attempt counts as two requests against that model's requests-per-minute limit, even though you may think of it as a single try on one model.

For capacity planning, this means ten attempts that are each refused at fast speed and then run at standard speed use twenty requests of that model's per-minute allowance. Allow for it if your traffic sits close to the requests-per-minute limit on a model where attempts start out fast.